**Two attachments share a timestamp. Which one comes first?**

*Also, while I'm at it, what order do the projects themselves arrive in? This is the Claude Compliance API.*

When two project attachments have the same `created_at`, the tie is broken by `id`. The primary sort for List project attachments is `created_at` ascending, so earlier uploads lead. List projects goes by creation date ascending, which puts the oldest project at the top of the first page.

One exception applies to attachments. For a project in the new projects experience, where Claude runs the work in remote sessions, attachments are sorted by file path rather than `created_at`. If your code needs chronological order for every project in a Claude Enterprise organization, sort the collected attachments yourself.